**Audit checklist: sorting old prefills by purpose before moving to Claude 4.6 or later**

A prefill is a partial assistant message that Claude continues from. Claude 4.6 and later models, along with Claude Mythos Preview, reject one on the last assistant turn, so each prefill in a Claude API codebase needs a replacement. Search for requests that end on an assistant message, write down what each prefill was for, and match it to an item below.

1. **It forced JSON, YAML or a similar structure.** Begin by telling Claude which structure to follow. Newer models match even complex schemas reliably when instructed, particularly with retries in place. Structured outputs, the feature built specifically to hold Claude's responses to a given schema, is also available.
2. **It pinned a classification answer.** Define a tool whose enum field lists the valid labels, or use structured outputs.
3. **It skipped an introduction**, as `Here is the requested summary:\n` did. Add this to the system prompt:

   ```text
   Respond directly without preamble. Do not start with phrases like 'Here is...', 'Based on...', etc.
   ```

   Output inside XML tags, structured outputs and tool calling also work. Post-processing can remove the occasional preamble that gets through.
4. **It refreshed context or kept a role consistent.** This practice is called context hydration. In very long conversations, place the reminder in the user turn. In a more complex agentic system, consider delivering the context through tools, exposed or encouraged by a heuristic such as the number of turns, or adding it during context compaction.